**The WorkOS setup flow in Claude's Identity and access settings**

The WorkOS setup flow is the part of Claude's Identity and access settings that supplies the values needed to configure single sign-on (SSO) with Okta: the ACS URL, the Entity ID, and the SCIM credentials used for automatic provisioning. Its location depends on the organization type:

- Team and Enterprise plans: claude.ai/admin-settings/identity
- Console organizations: platform.claude.com/settings/identity

The admin starts the SSO setup flow on that page and leaves it open next to the Okta Admin console while configuring the Okta application.